Trust in a new automated reviewer has to be earned, and Anthropic recommends three ways to do it: pilot the reviewer in shadow mode (running it while its decisions are not yet acted on), red-team it by testing it adversarially, and sample the approvals it gives. These steps were listed as learning points for a session with John Lopus and Liam Plambeck called "How Anthropic secures its agents."